**I know AWS IAM well but have never used Claude Platform on AWS. Give me the essentials: prefix, resources, conventions.**

Access control runs through AWS IAM policies. The service prefix is `aws-external-anthropic`, and the resource type is `workspace`. Every API route maps to an action in that namespace; for instance, `GET /v1/models` maps to `ListModels` and `POST /v1/files` maps to `CreateFile`.

Names follow the familiar AWS `VerbNoun` convention, with verbs chosen so that the `Get*` and `List*` wildcards produce a clean read-only boundary. Keep in mind that some `Get` actions, such as `GetFile`, include content downloads. Managed policies such as `AnthropicReadOnlyAccess` and `AnthropicInferenceAccess` are available for common access patterns.